**Design note: making eval spend for a Claude app add up**

The bill for evaluating a Claude-powered application can be larger than the scored results suggest. The eval runner, meaning the script that sends each test case through the app and grades the output, should record enough to explain the difference. Extra spend comes from four places.

*Rate-limit retries.* A loop that retries immediately after a 429 or overloaded error multiplies cost with no visible trace, and it can escalate a single transient 429 into a torn-down batch. The runner should back off with jitter (randomized delays) and cap the number of attempts. It should also store the retry count with each attempt, so that the data itself shows attempts run against attempts scored and the bill is not the only evidence.

*Re-run cases.* A runner that can repeat a failed case has to define whose grade, transcript and usage go into the results. The default is strict scoring per attempt: passing only on retry counts as a fail unless the team decides otherwise. Every attempt is counted in cost.

*Calls that completed but were never scored.* The model call may finish and the grader may then crash. That attempt goes to an errors sidecar file, and its row should carry `model` and `usage`. Spend accounting includes that usage, since a billed call costs money whether or not it produced a grade.

*Timed-out calls.* When a case exceeds its wall-clock ceiling, the runner fails it and records a timeout instead of a zero. The ceiling frees the slot and ends further retries, but it cannot abort the underlying request, which may go on running in the background.